`IZoomSDKAudioRawDataDelegate` is the base class for raw audio capture in the recording bot described by the Zoom plugin's Meeting SDK Linux guide. Its subclass `AudioRecorderDelegate` overrides `onMixedAudioRawDataReceived(AudioRawData* data)` and writes `data->GetBuffer()`, with length `data->GetBufferLen()`, to a file. Registration goes through the helper returned by `GetAudioRawdataHelper()`.

```cpp
class AudioRecorderDelegate : public IZoomSDKAudioRawDataDelegate {
    std::ofstream audioFile;

    void onMixedAudioRawDataReceived(AudioRawData* data) override {
        audioFile.write((char*)data->GetBuffer(), data->GetBufferLen());
    }
};

auto* audio_helper = GetAudioRawdataHelper();
audio_helper->subscribe(new AudioRecorderDelegate());
```